**Comparing video, screen share and transcript parameters in Zoom RTMS**

In Zoom RTMS, a client describes the media it wants through parameters sent in the handshake on the media WebSocket, the connection that carries data. The manual WebSocket example in the RTMS skill of the partner-built Zoom plugin (anthropics/knowledge-work-plugins) documents those parameters. Camera video and screen share look almost alike.

| Parameter | Video | Screen share |
|---|---|---|
| `content_type` | 3 (RAW_VIDEO) | 3 (RAW_VIDEO) |
| `codec` | 5=JPG, 6=PNG, 7=H.264 | 5=JPG, 6=PNG, 7=H.264 |
| `resolution` | 1=SD, 2=HD, 3=FHD, 4=QHD | 1=SD, 2=HD, 3=FHD, 4=QHD |
| `fps` | 1 to 30 | 1 to 30 |
| `fps` ceiling with JPG or PNG | 5 | 1 |
| `data_opt` | 3 (single active speaker) | not listed |

The frame rate ceiling for the image codecs is where they part. JPG or PNG video can run at up to 5 frames per second, while JPG or PNG screen share stops at 1. The sample settings respect both limits: video uses H.264 in HD at 25 fps, and screen share uses JPG in FHD at 1 fps.

```javascript
// Video
{ content_type: 3, codec: 7, resolution: 2, fps: 25, data_opt: 3 }
// Screen share
{ content_type: 3, codec: 5, resolution: 3, fps: 1 }
```

Transcripts have a shorter and entirely different set. Their `content_type` is 5, meaning TEXT, and `src_language` gives the source language, with 9 standing for English. A third field, `enable_lid`, controls language switching: setting it to `false` fixes the language so that there is no auto-switch.

```javascript
{ content_type: 5, src_language: 9, enable_lid: false }
```